During an online product launch, an event producer keeps getting messages from her director asking how many people are watching right now. Afterward, the director will want an overall picture of the audience and of the ads that ran.

Because the stream runs on Brightcove, she can query video and account analytics from Claude through the Brightcove MCP server, which connects Claude to her Brightcove account. The analytics tools named in the plugin's Claude marketplace listing include these:

```
analytics_get_summary
analytics_get_realtime_viewers
analytics_get_account_ccu
analytics_get_live_events
analytics_get_live_timeseries
```

For advertising, the listing also names SSAI tools. SSAI ad configurations are among the things that the server lets users manage.

```
analytics_get_ssai_impressions
analytics_get_ssai_ad_requests
analytics_get_ssai_session_summary
```

She asks her questions in plain language. According to the listing, read-only tools run immediately, and confirmation is requested for tools that change or delete data.